Yuki curates an internal catalog of Model Context Protocol (MCP) tools and displays metadata about each tool's parameters. On hearing that parameters may soon be marked as taking a file, she fears a one-off labeling style that clashes with every other kind of tool metadata she tracks.

The MCP File Uploads Working Group intends to avoid that clash. It treats file input descriptors, the declarations that an input is a file, as a form of input-parameter metadata. Such descriptors should remain consistent with the broader annotation taxonomy, which is why the Tool Annotations Interest Group is one of the working group's related groups. For her catalog, Yuki can think of a file descriptor as more parameter metadata and follow both groups. The descriptor itself is proposed in SEP-2356, which has Draft status.